`schema_enforcement_failed` is a `stop_reason` value on a Claude API response. It indicates that the output never matched the schema. A manual streaming tool loop built on the Anthropic Python SDK tests for it before collecting `tool_use` blocks (Claude's tool calls) and raises an error, so no tool is executed for that turn.

```python
if response.stop_reason == "schema_enforcement_failed":
    raise RuntimeError("output never matched the schema")
```